**`resultType` in MCP results**

`resultType` is a string field defined on the `Result` type of the Model Context Protocol (MCP) and inherited by types such as `CompleteResult`. It indicates the type of the result, which lets the client determine how to parse the object. Servers implementing protocol version 2026-07-28 MUST include it. Earlier protocol versions do not have the field, so a client receiving a result from such a server MUST treat the absent field as `"complete"`.

```json
{"resultType": "complete", "completion": {"values": ["flask"], "total": 1, "hasMore": false}}
```